**What stays out of the repository when Claude Tag configuration is versioned**

A team may keep its configuration for Claude Tag (Claude answering mentions in Slack channels) in version control and apply it through the beta Claude Tag API for Claude Enterprise organizations. The credential must not go into that repository, and it should not be passed around to other people. A copy that someone obtains would not stop working just because its creator moved on, since the organization owns it. The credential in question is the Enterprise Admin API key.